**My understanding is that I can connect Claude to Maryland Community Compass without logging in or getting credentials. Have I got that correct?**

You have. The Maryland Community Compass MCP server, which is the piece that supplies tools to Claude, requires no authentication. One condition applies: requests must come from a US-based network. If you meet that condition, Claude gets access to more than 20 tools that let it answer questions about any Maryland address, parcel, or geography. All of those tools are read-only, so Claude can use them to retrieve information from the platform but not to change anything in it.